**Checking that a new review skill matches your original review**

Comparing two reviews of one agreement is the way to check a freshly saved NDA skill in Claude. You already have the review you corrected yourself. To get the second, open a fresh chat in your NDA playbook project, attach that same agreement, and run the skill by typing its command. When the next counterparty draft comes in, attach it to a new project chat and type that command, `/nda-first-review`, again.